**Q: How much time should I block out for oncall-kit setup, and will I know what each step changes beforehand?**

You should know in advance. Anthropic's oncall-kit `oncall-setup` skill tells Claude to open every phase, before any tool call, with a four-line briefing: what happens, how long it takes, what changes, and what the gate at the end will ask you. Claude is then to run the phase, deliver its output and stop at that gate.

The skill's estimates are Discover ~10 min, Mine ~30–60 min of Claude's work plus ~20 min of your review, Interview ~15 min of questions, Validate ~30 min, and Install ~15 min of you pasting routines.